**Seeing which credentials a vault holds**

A developer who wants to know which credentials are in a particular vault on the Claude API needs that vault's identifier, a string such as `vlt_011CZkZDLs7fYzm1hXNPeRjv`. The identifier goes into the URL as the `vault_id` path parameter, and the request is sent with GET. This operation is named List Credentials, it is in beta, and its route is `/v1/vaults/{vault_id}/credentials`.

```
GET /v1/vaults/vlt_011CZkZDLs7fYzm1hXNPeRjv/credentials
```